Looking only at smaller models when a Claude API application feels slow leaves out half the options. Smaller Claude models do usually start responding sooner, with a shorter time to first token (TTFT), and write at a higher speed. Yet a task that takes several turns can sometimes be completed in fewer of them by a more capable model. For that reason, model selection aimed at latency lists candidates on both sides of the model now in use.